Where should input checking live for a tool that Claude calls through the beta tool runner in TypeScript? That depends on how the tool was declared. A tool described by JSON Schema gets no runtime validation from the runner, so the checks belong inside its `run` function; this is the `betaTool()` case. A tool described by a Zod schema is validated by the runner first, and `run` is never called on input that fails. That automatic check is what `betaZodTool`, from `@anthropic-ai/sdk/helpers/beta/zod`, provides.